Claude Platform on AWS and Claude Models on Google Cloud (Anthropic managed) route the email about a revoked or disabled customer-managed key (CMEK) to a different recipient than usual. On these two, Anthropic usually emails the person who completed the organization's setup, instead of the members who can manage encryption keys. A CMEK is a key you hold in your own key management service for encrypting your data, with access through Enterprise Frontier Safeguards (in beta) or Enterprise Data Controls.